**Q: How do I pass data between the main-window copy and the in-meeting copy of my Zoom App?**

Connect the two instances, then exchange messages. The Zoom Apps SDK reference in the partner-built Zoom plugin (Anthropic's knowledge-work-plugins repository) has both the main client instance and the meeting instance call `await zoomSdk.connect()` and listen for the `onConnect` event. One side sends with `zoomSdk.postMessage()`, and the other receives through an `onMessage` listener that parses `event.payload` with `JSON.parse`.

```javascript
await zoomSdk.connect();

zoomSdk.addEventListener('onConnect', (event) => {
  console.log('Connected to other instance');
});

await zoomSdk.postMessage({ type: 'settings', data: mySettings });

zoomSdk.addEventListener('onMessage', (event) => {
  const { type, data } = JSON.parse(event.payload);
  if (type === 'settings') {
    applySettings(data);
  }
});
```

In this example, the receiver checks the `type` field before handing `data` to the app's `applySettings` function.